Hand-written tool schemas are used in three situations with the Claude API. The first is the manual approach to tool use. The second is an SDK that has no support for the tool runner, the beta feature that otherwise generates schemas from code. The third arises in the Claude PHP SDK, where a run closure is wrapped around a schema supplied by the developer and nothing is generated automatically. The PHP class that does this wrapping is `BetaRunnableTool`.